Claude Code artifacts are web pages of a session's work that update in place. When Claude Code updates one, the page that is already open refreshes where it is, and teammates see the updates the moment they are published. Anthropic described this behavior when it announced artifacts for Claude Code on June 18, 2026.